**Onboarding letter: what a new engineer should know before editing our Claude stream handler**

Welcome to the team. Our agent calls the Claude Messages API with streaming, and one behavior shapes much of the handler that you are about to read.

While a response streams, safety classifiers examine it, and they can end it early if it may violate a policy. The result is a streaming refusal. An app is exposed if it displays text on arrival, acts on incomplete output such as a tool call, carries a conversation on after a stream stopped early, or follows the events of a Managed Agents session. Ours does the first three.

Refusals are not something we turned on. They are always on, for all models, in both the Messages API and Managed Agents. Changing hosts would not remove them: the Messages API has them on the Claude API, Claude Platform on AWS, Amazon Bedrock, Amazon Bedrock (bedrock-runtime), Claude Models on Google Cloud (both Anthropic managed and Google managed) and Microsoft Foundry. For Managed Agents they are in beta on the Claude API and Claude Platform on AWS.

You will not find refusal logic among our error handling, and that is deliberate. A refused stream closes in the ordinary way and emits no error event. The sole evidence is the stop reason on `message_delta`, the event just before `message_stop`.

The timing explains a delay that may look like an oversight. A tool call can stream in full and the response can still be refused afterward. We therefore hold any tool that changes something, such as the one that updates tickets, until the stop reason has arrived. Please keep that wait in place when you optimize latency.